**Why the last competitor review went nowhere**

Sunita, head of product at an education company, received a competitor review full of impressions. Nothing could be compared across apps, her own product was never mentioned, and it closed without advice.

A heuristic audit prompt in Claude Cowork avoids those gaps through four choices. It names a rubric, Nielsen's ten heuristics plus three custom ones, which yields comparable scores. It asks where each competitor is stronger or weaker "than us," so every finding is measured against the current product. It requests a clear recommendation, three patterns worth stealing and three to avoid, which makes the teardown a decision rather than a report. Finally, the files in the working folder act as evidence: every score points at a frame there. Sunita's team supplies competitor screenshots, its own screens and its rubric in that folder.